**Reciprocal Rank Fusion: a worked example**

Reciprocal Rank Fusion (RRF) scores a chunk by summing 1/(k + rank) over each search system. Claude Academy's "Claude with Amazon Bedrock" course works an example with k=1. `VectorIndex` (semantic search) ranks Section 2, Section 7, Section 6, while `BM25Index` (lexical search) ranks Section 6, Section 2, Section 7.

- Section 2: 1.0/(1+1) + 1.0/(1+2) = 0.833
- Section 7: 1.0/(1+2) + 1.0/(1+3) = 0.583
- Section 6: 1.0/(1+3) + 1.0/(1+1) = 0.75

Sorted by score, the final ranking is Section 2, Section 6, Section 7.